**Per-project totals are fine, but can I see who is active inside each Claude project, or which group?**

Add `group_by[]` to your call to the Get Chat Project Usage endpoint of the Claude API (`GET /v1/organizations/analytics/apps/chat/projects`), which needs a Claude Enterprise plan and a `read:analytics` key. Use `group_by[]=user_id` to break projects out per member, or `group_by[]=rbac_group_id` to break them out per RBAC group. Those are the two supported dimensions; anything else returns 400, and the parameter accepts at most 100 entries.

Each grouped row carries the requested dimension values as additional fields. Paging doesn't change: grouped responses continue through `next_page` just as ungrouped ones do.